Marking an MCP server as `alwaysLoad` does not force every one of its tools to load in Claude Code. Since the September 29, 2026 release, version 2.1.285, an individual tool on a `--mcp-config`, Agent SDK or plugin server can remain deferred despite the server-level setting. The tool opts out by setting its own `_meta['anthropic/alwaysLoad']` to false.